Greta inherited the Slack admin role from a colleague who left few notes. Claude can reach the issue tracker from #design-reviews, and she can't tell who granted that or at what level.

Claude Tag shows this per channel. Greta goes to `claude.ai/admin-settings/claude-tag`, opens the channel from the **Channels** tab under **Claude's access**, and reads the channel's **Claude's access** table. It lists the access that reaches the channel. An item that a bundle (a group of access items) brings is listed under that bundle's row.

The **Inheritance** column answers her question about the level. For each bundle, and for each item outside a bundle, it shows whether it was added on the channel's page or inherited from the workspace or from **Slack**, the page that covers every channel of every paired workspace.